Not every response in a C# tool loop contains a call to run, so code that handles calls itself has to check first. With the Claude API's tool runner (beta), two conditions mean there is nothing to do: a stop reason other than `tool_use`, or a `null` search result. Leaving the runner's state alone in those cases lets the loop finish normally. The search relies on `TryPickToolUse`.

```csharp
await foreach (var message in runner)
{
    var call = message.Content
        .Select(block => block.TryPickToolUse(out var toolUse) ? toolUse : null)
        .FirstOrDefault(toolUse => toolUse is not null);

    if (message.StopReason != "tool_use" || call is null) continue;
    // handle the call
}
```